What should a client do when it tried to resume a Claude Messages API stream by sending a token, and the new stream failed as well? It repeats that request with the token unchanged. The token in question came from the `message_delta` event of the earlier stream, which is where the API delivers it. It is called a resumption token and belongs to Resumable Messages, which is in beta and applies only to requests that enable it.